A ski resort's guest chatbot warns staff when a conversation is nearly too long for the model, yet the warning never fires. The code reads only `input_tokens` from each Claude API response. The bot also uses prompt caching for its trail guide and lift schedule.

Every response reports what the request consumed in its `usage` field. With prompt caching, the input count is split across three fields, and all three count toward the context window, the text Claude can reference while it responds:

```text
input in the context window =
    input_tokens
  + cache_read_input_tokens
  + cache_creation_input_tokens
```

Cached content still takes up space, so `input_tokens` alone understates how full the window is. The warning should use the sum of the three fields. It should also allow for Claude's output in that turn, because the output counts toward the window too.